**Code Review: First Draft of a Claude Eval in Python**

The code under review follows the evaluation pipeline in the Claude Academy course "Claude with Amazon Bedrock". The names `add_user_message` and `chat` are that course's helper functions.

```python
def run_prompt(test_case):
    prompt = f"""
Please solve the following task:

{test_case["task"]}
"""
    messages = []
    add_user_message(messages, prompt)
    output = chat(messages)
    return output

def run_test_case(test_case):
    output = run_prompt(test_case)
    # TODO - Grading
    score = 10
    return {"output": output, "test_case": test_case, "score": score}
```

**On `run_prompt`:** The function does one job. It places the test case's `task` value into the prompt template, adds that text to an empty message list as a user message, calls `chat`, and returns what Claude sent back. Approved as written.

**On the prompt text:** The template carries no formatting instructions, only a request to solve the task. Claude will likely answer at greater length than the eval needs. This is acceptable for a first pass, since the course also begins with this bare prompt and refines it in later iterations, but anyone reading the outputs should expect verbosity.

**On `run_test_case`:** Calling `run_prompt`, grading, and then returning a dictionary keyed by `output`, `test_case` and `score` keeps each reply together with its input and its grade.

**On `score = 10`:** This line is a placeholder. It allows the pipeline structure to be exercised before real grading logic exists, so it can stay while the plumbing is being tested. It does not measure correctness: a wrong answer from Claude scores 10 just as a right one does. Please keep the TODO comment, and do not report these scores as a measure of prompt quality until a grader replaces the constant.